**Q: Must I hand-build an HTTP header to tie a Claude SDK call to an end customer, or is there a proper parameter?**

There is a parameter. The Claude SDKs and the `ant` CLI take a `user_profile_id` argument, whose value is the `uprof_` ID of a user profile, the record that represents one of your end customers. Each SDK spells the argument in its own casing, so check your language's convention before copying the Python name. In Python it looks like this, where `saved_profile_id` holds the ID you stored at registration:

```python
message = client.messages.create(
    model="claude-opus-5-6",
    max_tokens=16000,
    messages=[{"role": "user", "content": "Summarize this order"}],
    user_profile_id=saved_profile_id,
)
```

Over raw HTTP on the Claude API, the equivalent is the `anthropic-user-profile-id` header. Pass the ID on every request, since calls without one are attributed to nobody.